Fallback credit applies to a single category of tokens: those the refused request read from the prompt cache. This Claude Messages API beta bills that portion at the read price when the request is retried on another model with the refusal's token. As an illustration, re-caching 100,000 tokens on a fallback model priced at $5 USD per million input tokens costs $0.625 USD without the token and $0.05 USD with it. The refusal itself and the retry's remaining tokens are billed as usual.